A company that has both a backend calling the Messages API and an agent hosted as a managed agent has two separate upgrades to plan for Claude Opus 5.6. The backend follows the model's migration guide, with its checklist for each starting model. That guide stops at Messages API code. The agent is handled through the steps for moving an agent to a new model, which belong to Claude Managed Agents.